# How to enable `javascript_exec` and `file_upload` with human approval in Python

These steps apply to the beta browser toolset in the Anthropic Python SDK. `MyBrowser` is your driver, a subclass of `BetaAbstractBrowserToolset20260801` that implements both members. You also supply `backend`, `url_policy`, and `ask_user()`, a function that puts a yes-or-no question to a person.

**1. Write a factory for the approval callback.** The callback reads `member`, `input`, and `tab_url` from a `BetaConfirmContext`.

```python
import json
from collections.abc import Callable
from urllib.parse import urlsplit

from anthropic.tools.browser import BetaConfirmContext

GATED = {"javascript_exec", "file_upload"}


def shown(value: object) -> str:
    return json.dumps(value, ensure_ascii=True, indent=2)


def make_confirm() -> Callable[[BetaConfirmContext], bool]:
    granted: set[tuple[str, str, str]] = set()

    def confirm(context: BetaConfirmContext) -> bool:
        name = context.member
        if name not in GATED:
            return True
        detail = shown(context.input.to_dict())
        page = context.tab_url
        where = shown(page) if page else "a tab with no URL"
        question = f"Allow {name} on {where}?\n{detail}"
        if page is None or urlsplit(page).scheme not in ("http", "https"):
            return ask_user(question)
        key = (name, page, detail)
        if key not in granted and ask_user(question):
            granted.add(key)
        return key in granted

    return confirm
```

The question names the member, the URL, and the input. Page text can end up in the last two, so `shown()` escapes anything beyond printable ASCII first. Members outside `GATED` pass without a question. A yes is stored for one member, one URL, and one exact input. Tabs with no URL (`tab_url` is `None`) or with a scheme other than `http` or `https` have no web origin, so the person is asked each time.

**2. Construct the toolset.**

```python
browser = MyBrowser(
    backend,
    configs={"javascript_exec": {"enabled": True}, "file_upload": {"enabled": True}},
    confirm=make_confirm(),
    url_policy=url_policy,
)
```

**3. Add a `file_policy` argument.** `file_upload` needs one in addition to what step 2 shows, such as a `BetaLocalFilePolicy` for a browser that shares the SDK process's filesystem.

**4. Keep approvals separate.** Every `make_confirm()` call starts with an empty `granted` set. Call it once per toolset, and build a separate toolset for each user.